In Claude Code's fullscreen rendering, keeping the view at the bottom as new output arrives is controlled by `autoScrollEnabled`. Phone push notifications that Claude sends at a moment of its own choosing are allowed through a different key, `agentPushNotifEnabled`. User, project, local and organization-managed settings are all valid homes for these two keys.